**Q: We're moving some teams from a Claude Console organization to Claude Enterprise. Besides groups and custom roles, what does the Admin API open up on the Enterprise side?**

These areas of the Admin API are available to Claude Enterprise (claude.ai) organizations and not to Claude Console (Claude Platform) organizations:

- Plugins
- Project tags, in beta
- Claude Tag, in beta
- Spend limits
- Claude Academy enrollments

Two conditions apply. Project tags and Claude Tag are beta features, while plugins and spend limits carry no beta label. Claude Academy enrollments have an exception: a Claude Enterprise organization with HIPAA readiness enabled cannot use them. Claude Enterprise also authenticates with a different Admin API key than Claude Console, so the key from your Console organization is not the one to use for these calls.